**Quick one: removing vs. archiving a Managed Agents session in Python. Same method? And is it the agent's ID I pass?**

They are two methods, and each wants the session's ID. For Claude Managed Agents, the Python SDK puts both under `client.beta.sessions`:

```python
client.beta.sessions.delete(session_id="sesn_011CZxAbc123Def456")
client.beta.sessions.archive(session_id="sesn_011CZxAbc123Def456")
```

The keyword argument is `session_id` in either call. You can recognize the right value by its prefix: session IDs have the form `sesn_...`, as in the sample above, and your code can read the ID as `session.id` from the object that `client.beta.sessions.create` returned. Call `delete` to delete the session and `archive` to archive it.